**Q: We make a lot of structured-output requests from Ruby with tracing turned on. Has the SDK done anything about schema overhead?**

Two performance improvements in Anthropic Ruby SDK 2.18.0 (2026-12-07) addressed it. The first made the conversion of model classes and tools to JSON schemas faster. That covers tool definitions as well as the model classes you use to describe output.

The second was in tracing. Before 2.18.0, tracing deep-copied the JSON schema of a structured-output request on every call, and that release stopped the copying. If your project is pinned to an earlier version of anthropic-sdk-ruby, upgrading to 2.18.0 or later gets you both changes.